**Q: Which version and feature flags of `rmcp` for a stdio MCP server?**

The Model Context Protocol (MCP) weather tutorial for Rust uses version 3.4 of `rmcp` with three features turned on. Put this line under `[dependencies]` in `Cargo.toml`:

```toml
rmcp = { version = "3.4", features = ["server", "macros", "transport-io"] }
```

`rmcp` is the MCP SDK for Rust, and these features cover server implementation, procedural macros, and the stdio transport, which uses standard input and output. The crate's minimum Rust version is 1.88. Since this setup runs over STDIO, keep `println!()` and `print!()` out of the server, as writing to stdout corrupts the JSON-RPC messages and breaks it.